Firewall logs at a port-crane maintenance firm show steady outbound traffic on port 7844 from the host that lets Claude reach a parts catalog. The sysadmin wonders who is on the other end and what they see.

The traffic belongs to an MCP tunnel on Claude Platform (research preview), which connects a workspace to private Model Context Protocol (MCP) servers. Cloudflare supplies the outbound transport, and `cloudflared` is its connector running on that host. MCP request and response payloads are unreadable to Cloudflare. Connection metadata does reach it:

- the egress IP address of the `cloudflared` host
- a fingerprint of that host
- connection timing and byte volume
- the tunnel's assigned `*.tunnel.anthropic.com` subdomain

For this research preview Cloudflare is a subprocessor, and its agreement with Anthropic restricts how Cloudflare may use that telemetry.